**Narrowing the question to one team and one stretch of time**

An Admin at a consulting firm wants to know how the research team used Claude Cowork over the past quarter, and whether it helped with client briefings in particular.

Smart reports on Claude Enterprise let her define that scope, with one limit on dates. She chooses five things:

- a team, here research
- a time range of up to the last 28 days
- one or more products: chat, Claude Code, Claude Cowork, or the unified chat and Cowork experience
- the focus areas for the analysis
- any custom questions for Claude to answer while analyzing the transcripts

A full quarter is out of range, so she picks the last 28 days, selects Claude Cowork, and adds a custom question about client briefings. The feature must be turned on in the organization's settings beforehand.